Making Enterprise Frontier Safeguards (EFS, in beta) available to one's own customers on Google Cloud calls for a different path than the standard EFS setup for Claude on Google Cloud's Agent Platform. A company in that position should not work from the standard instructions. The procedure written for this case is the Google Cloud setup steps for platforms.